# Troubleshooting caveats in Claude for Manufacturing output

The skills of Claude for Manufacturing, a plugin in Anthropic's `claude-plugins-official` repository, state a limit when a setting is missing from the plant's config profile. This table traces common caveats to their causes.

| What appears | Missing setting |
|---|---|
| `daily-production-report` gives output only and explains that availability cannot be computed. | Shift pattern and day boundary |
| `root-cause-capa` lists shift-clustering among checks that could not run and leaves cross-midnight attribution unresolved. | Shift pattern and day boundary |
| Either skill refuses to correlate across sources and reports an alignment gap. | Source clocks (each source's timezone and skew) |
| The "maintenance work orders in progress" line comes from the maintenance export, or is omitted with a note when no export exists. | Live custom CMMS (maintenance system) connector |
| `breakdown-diagnosis` has no live asset records, open tickets or current PM plan and reads exported history. | Live custom CMMS connector |
| The freshness banner names maintenance as export-sourced in `morning-plant-pulse`, `breakdown-to-next-report`, `data-consolidate` or `root-cause-capa`. | Live custom CMMS connector |
| `data-consolidate`, `morning-plant-pulse` and `daily-production-report` propose every data fix again, and affected figures are provisional. | Approved normalizations |
| An ERP reader says *scope not set* and pulls nothing it would have to guess the scope of. | ERP scope: plant parts and locations |
| `data-consolidate` says once that the ERP returned no work orders. | ERP scope: work order source |
| The revision check in `quote-build` or `supplier-quote-request` says where it looked and holds its hard stop. | ERP scope: part revision |

The commercial skills carry similar flags. `supplier-quote-request` marks ERP vendors as not confirmed approved when the approved supplier list is absent, and marks part-record clauses unverified when standards and clauses are absent. A constraint-free bid/no-bid recommendation from `customer-inquiry-intake` points to a missing capability profile.